**How much faster did AirOps get with the Claude Agent SDK?**

AirOps CEO Alex Halliday put the change at 60 hours down to 5 hours for what he called time to quality. In Anthropic's customer case study on AirOps, he said: "Development with the SDK was straightforward and more powerful. Time to quality went from 60 hours to 5 hours." The Claude Agent SDK is a collection of tools that helps developers build agents on top of Claude Code. Halliday was comparing it with the orchestration frameworks AirOps had used earlier, which he called brittle: setup decisions sometimes required full refactors, and testing different configurations took enormous effort. The figures are Halliday's own account of AirOps' experience.